**Q: I run a small sales team and feel like I only see a sliver of what my reps do. What did things look like at OpusClip before they brought in Claude Code?**

Much like that. Franz-Josef Schrepf, OpusClip's Head of Enterprise Revenue and Partnerships, managed six sales and customer success reps and had visibility into only a fraction of their work. "I could sit in on maybe two or three calls per week," he said in Anthropic's case study, adding that call notes were unreliable. Renewal prep took hours of manual work per account: screenshotting dashboards, downloading contracts, pulling transcripts, and copying notes. Context was scattered across five or six tools.